**Q: Total beginner here. My TypeScript MCP chatbot is supposed to talk to Claude. Where does the key come from, and can I just paste it into index.ts?**

Get an Anthropic API key from the Claude Console, and store it in a `.env` file instead of in your code. That is how the TypeScript "Build an MCP client" tutorial for the Model Context Protocol (MCP) handles it. Create the file, replacing the placeholder with your own key:

```bash
echo "ANTHROPIC_API_KEY=your-api-key-goes-here" > .env
```

The `ANTHROPIC_API_KEY` value must be kept secure, so tell Git to ignore the file:

```bash
echo ".env" >> .gitignore
```

The client then loads the variables in `.env` with `dotenv.config({ quiet: true })` and reads the key as `process.env.ANTHROPIC_API_KEY`.